# Risk Register: Model Upgrades for a Claude API Product

This register covers a product with one route on Claude Sonnet 4 and one fast mode route on Claude Opus 4.7.

**R1. The Sonnet route is down.** Claude Sonnet 4 (`claude-sonnet-4-20250514`) was retired on June 15, 2026, and all Claude API requests to it began returning an error. *Response:* move to Claude Sonnet 4.6, the recommended upgrade, or evaluate Claude Sonnet 5. The External Researcher Access Program was the path for researchers who needed continued access to Claude Sonnet 4 or Claude Opus 4.

**R2. Thinking configuration breaks on a later move.** The setting `thinking: {type: "enabled", budget_tokens: N}` is manual extended thinking. It was deprecated on Claude Sonnet 4.6, and Claude Sonnet 5, launched June 30, 2026, answered it with a 400 error. *Response:* avoid building on it. Adaptive thinking was the default on Claude Sonnet 5.

**R3. Priority Tier is lost.** Claude Sonnet 5 matched the tools and platform features of Claude Sonnet 4.6 at launch with one exception, Priority Tier. *Response:* check whether the route depends on it before choosing Claude Sonnet 5.

**R4. Token estimates run low.** The Claude Sonnet 5 tokenizer turned the same text into approximately 30% more tokens, varying with content and workload shape. *Response:* measure with real prompts.

**R5. The fast route fails.** Fast mode for `claude-opus-4-7` was deprecated on June 25, 2026, and `speed: "fast"` requests were set to return an error after removal on July 24, 2026. Stepping back to `claude-opus-4-6` would avoid the error but not keep the speed, since from June 29, 2026 it ran such requests at standard speed and standard rates. *Response:* migrate to fast mode on Claude Opus 4.8.